Each time Aiko reopens a Claude Code cloud session to continue work on her mobile backend, she waits while all her packages reinstall. Nothing in the project has changed.

Her install runs as a SessionStart hook, and hooks execute on every start and every resume, which adds startup latency. Setup scripts differ: they benefit from environment caching, a filesystem snapshot that lets later sessions skip the script.

Aiko can keep the hook and have it skip finished work. This excerpt runs `npm install` only when the hashed files have changed:

```bash
hashes=node_modules/.install_pkgs.sha256

if ! sha256sum --check --status "$hashes" 2>/dev/null; then
  rm -f "$hashes"
  if npm install; then
    sha256sum scripts/install_pkgs.sh package.json package-lock.json > "$hashes" || rm -f "$hashes"
  fi
fi
```

Any other file the install reads, such as `.npmrc`, needs adding to the `sha256sum` line that saves the hashes. Otherwise old packages remain after that file changes.